A CronJob called `mcp-tunnel-cert-renew` performs the daily server certificate renewal in Helm installs of the Claude Enterprise MCP tunnel stack that use a setup token or your own certificate authority (CA). Configure an alert for any of its Jobs that fail. The warning on the tunnel's page in claude.ai never covers the server certificate, so it can't replace that alert. The name assumes the install name `mcp-tunnel`; an install named differently uses its own name in place of that.